Invoices, expenses, payments and purchase orders can be both read and created from a conversation with Claude, and the status of budgets and margins can be checked there too, when the records live in Productive. The listing that groups these abilities under "Budgeting and finances" belongs to the Productive connector on the Claude marketplace.